**I'm new to the Claude API. If I send a PDF, does Claude only read the words, or can I ask about the graphs too?**

You can ask about the graphs. PDF support on Claude Platform covers any text, pictures, charts, and tables in a PDF that you provide, so a question about a bar chart is as valid as one about a paragraph. Typical uses include analyzing financial reports along with their charts and tables, pulling key information out of legal documents, helping translate a document, and converting a document's information into structured formats. All active Claude models support PDF processing. You send the file through the Messages API in a `document` content block, alongside a text block that holds your question.